**`text` blocks next to tool results: allowed only at the end**

A `text` block may share a Claude API `user` message with `tool_result` blocks, provided it comes after every one of them. The results occupy the start of the content array, and text placed ahead of a result triggers a 400 error. Trailing text is correct when the preceding assistant turn called client tools only.

```json
{
  "role": "user",
  "content": [
    { "type": "tool_result", "tool_use_id": "toolu_01", "content": "15 degrees" },
    { "type": "text", "text": "What should I do next?" }
  ]
}
```